A root-cause explanation that runs on at length is one thing Claude Fable 5 can produce when left without steering, particularly at higher effort. Related patterns include reviewing options it has no plan to take, writing PR descriptions with heavy structure and adding code comments that narrate the following line. You could forbid each pattern by name, but a shorter fix works equally well: one brevity instruction.